The Claude Console's **Encryption keys** section, which covers customer-managed encryption keys (CMEK), can be missing for three reasons:

1. **Organization** isn't selected in the dropdown menu at the top of the Data retention page.
2. Your role doesn't include the section.
3. CMEK isn't turned on for your organization.

Rule out the dropdown first, since the other two causes apply only if the section is still absent after you select **Organization**. For the third cause, your Anthropic account team turns CMEK on.